A personal widget on a phone or tablet Home Screen became something that Pro, Max, and Ultra subscribers could request from Claude, in beta, according to an announcement dated December 14, 2026. It covered the Claude app on three kinds of device: iPhone, iPad, and Android. The announcement appeared in the Claude changelog under the title "Ask Claude for a Home Screen widget."